A support-ticket router requires Claude to call a classification function on every incoming message. The team also switched on reasoning and logs it for debugging, yet the log is empty: each response opens directly with the function call.

That is how the Claude API handles forced tool use under adaptive thinking. Forced tool use means the request's `tool_choice` obliges Claude to call a tool. Adaptive thinking, set with `thinking: {"type": "adaptive"}`, is the mode in which Claude determines when and how much to think. Adaptive thinking accepts a forced call, apart from certain models that are exceptions, so the team should confirm support for any model it adopts.

On a model that accepts the combination, the forced call skips thinking altogether. The tool call comes first in the response, and no `thinking` block appears. The router's logging code should therefore not expect reasoning on these forced requests.